Volunteers at a tool-lending library let an agent check stock unattended but want to approve each reservation. One Python loop for Claude Managed Agents (beta) handles both by matching each custom tool call's `evaluated_permission`. Here `call_tool` and `approved_by_user` are the library's own functions.

```python
def send_result(event):
    client.beta.sessions.events.send(session.id, events=[{
        "type": "user.custom_tool_result",
        "custom_tool_use_id": event.id,
        "content": [{"type": "text", "text": call_tool(event.name, event.input)}],
    }])

with client.beta.sessions.events.stream(session.id) as stream:
    for event in stream:
        match event.type:
            case "agent.custom_tool_use":
                match event.evaluated_permission:
                    case "allow":
                        send_result(event)
                    case "ask":
                        approved = approved_by_user(event.name, event.input)
                        client.beta.sessions.events.send(session.id, events=[{
                            "type": "user.tool_confirmation",
                            "tool_use_id": event.id,
                            "result": "allow" if approved else "deny",
                        }])
                        if approved:
                            send_result(event)
            case "session.status_idle" if event.stop_reason.type != "requires_action":
                break
```

A denied call gets no result from the loop, because the server answers it. The loop has gaps: it doesn't survive dropped streams or restarts, and it leaves confirmations for built-in or MCP tools unanswered. It also still runs the tool if the call closes during approval, such as after an interrupt or another client's denial.